A finance analyst runs the same multi-agent fact-check twice. One run accepts a sentence that the other flags, even though a source mostly backs it, and he suspects a bug.

This is expected from an adversarial skeptic pass in a Claude Code dynamic workflow, where agents spawned by Claude's script try to refute confirmed verdicts. The pass can be stricter than anticipated, and a given run may confirm or flag borderline claims.

The Claude Cookbook investor-update example names three candidates. A survey confirms a 12,400 figure, but no source gives a prior baseline for "grew". An article says the company "recently expanded" into three categories without placing the launches in Q2. A skeptic may also object to calling a six-hour outage "brief". The analyst should review such flags by hand: an over-strict flag costs a minute of human review, while an under-strict pass costs credibility with investors.